A runbook copied from a previous job says "step one: create an Admin API key." The engineer following it now works on a solar-panel quoting tool, where one team uses Claude Platform on AWS and another uses Claude Models on Google Cloud (Anthropic managed).

That first step doesn't carry over. An Admin API key is the credential for managing a Claude Console organization (`platform.claude.com`) or a Claude Enterprise organization (`claude.ai`). On Claude Platform on AWS and on Claude Models on Google Cloud (Anthropic managed), use the platform's own credentials instead.

The engineer rewrites the step so that each team uses the credentials of the platform it runs on. Before scripting further, he also checks which Admin API endpoints can be called on those two platforms.